**I want my Claude Code mod's slash command to pop open a pane that takes keystrokes right away and goes away on Esc, without leaving text in the transcript. How?**

Call `$.ui.open` from a `command.run` hook filtered on your command, inside the mod's `register(on)` function:

```javascript
on('command.run', { command: 'hello-tabs' }, async ($) => {
  await $.ui.open({ id: 'hello-tabs', title: 'Hello tabs', focus: true, closeOnEscape: true })
  return {}
})
```

Setting `focus: true` hands the keyboard to the pane, and `closeOnEscape: true` lets Esc close it. Returning the empty object `{}` keeps the transcript free of output from the command. You still need a `ui.render` hook to supply the pane's content, since opening a pane doesn't draw anything.